The Legistry connector covers invoicing and dunning for German GmbH and UG companies. According to its Claude marketplace listing, Claude can issue invoices and credit notes (Gutschriften), view open invoices, and create dunning notices (Mahnungen), the reminders for unpaid invoices. Its tool list includes `create_rechnung` (Rechnung means invoice) and `create_mahnung`. Claude asks the user's permission before issuing an invoice.